A `pause_turn` retry loop continues Claude Messages API turns whose server tools reached the iteration limit. This Python version begins with `container_id = None`, makes at most `max_requests` calls, and exits on the first stop reason other than `pause_turn`. Each pause appends the content as an assistant message and saves any container ID. The last response is returned if the cap is reached. Requests enabling Resumable Messages (beta) need a resumption token instead.

```python
def handle_server_tool_conversation(client, user_query, tools, max_requests=5):
    messages = [{"role": "user", "content": user_query}]
    container_id = None
    for _ in range(max_requests):
        response = client.messages.create(
            model="claude-opus-5-6",
            max_tokens=4096,
            messages=messages,
            tools=tools,
            container=container_id,
        )
        if response.stop_reason != "pause_turn":
            return response
        messages.append({"role": "assistant", "content": response.content})
        if response.container:
            container_id = response.container.id
    return response
```